# Code review: forwarding computer toolset calls to a remote desktop

The change adds a driver for the Anthropic TypeScript SDK's beta computer toolset (`computer_toolset_20260801`). The remote service behind it has no `zoom` action. Modifiers and type annotations are omitted, and `remote` and `rewrite` are the author's own code.

```ts
class RemoteDesktop extends BetaAbstractComputerToolset20260801 {
  execute(ctx, name, input) {
    return this.remote.call(name, rewrite(input));
  }
}

const desktop = new RemoteDesktop(remote, { confirm });
```

**Approach: accepted.** Overriding `execute(ctx, name, input)` and skipping `super` is the supported way to forward every call to a remote desktop. If the goal had been to run code around each call and keep the individual tool methods, the override would call `super.execute(...)` instead.

**Blocking: the model is offered `zoom`.** Normally a tool that the subclass doesn't override goes to the API as `enabled: false`. An `execute` override changes this, because it marks every tool as served and the model sees the full set. Disable whatever the remote side cannot perform with the `configs` option, which turns off tools individually:

```ts
const desktop = new RemoteDesktop(remote, {
  confirm,
  configs: { zoom: { enabled: false } },
});
```

Add a similar entry for every other tool that the service lacks.

**Blocking: `rewrite(input)` bypasses approval.** The `confirm` callback, which approves or refuses each call, has already answered by the time `execute` runs. Nothing inspects an input modified at this point, so the approver may agree to one input while a different one reaches the desktop. Please forward `input` as it was approved.